**Remove Slack Channel (Claude Tag, Anthropic beta API)**

Remove Slack Channel takes a Slack channel out of Claude Tag.

```
DELETE /v1/organizations/claude_tag/slack_channels/{id}
```

Deletion happens in two stages. The channel's stored settings and its Bundle Targets are deleted at once. After that, in the background, the channel's sessions and their transcripts, its memory, its routines and the artifacts published from it are deleted. None of this can be restored. The channel in Slack and its messages are unchanged.